Fatima leads a six-person team and has been messaging each new hire the same Claude Code environment variable to set by hand. She wants to place it once and have the right people receive it.

In Claude Code, the audience of an `env` entry is determined by which settings file contains it:

| Location | Who gets the variable |
| :- | :- |
| `~/.claude/settings.json` | One person, across all their projects |
| `.claude/settings.json` | Everybody working in that project |
| Managed settings | The entire organization |

Fatima picks `.claude/settings.json`, which is checked into source control with the project. Her personal preferences stay in `~/.claude/settings.json`. If a value had to reach the whole organization, an admin would deploy it through managed settings. She remembers that project settings can't set certain variables, `CLAUDE_CONFIG_DIR` among them.